**The Forest Canopy Theme in Anthropic's theme-factory Skill**

Anthropic's `anthropics/skills` repository on GitHub holds skills, which the repository's README defines as "folders of instructions, scripts, and resources that Claude loads dynamically to improve performance on specialized tasks." Each skill lives in its own self-contained folder. One of them, theme-factory, keeps a `themes` directory, and the file `skills/theme-factory/themes/forest-canopy.md` defines a theme named Forest Canopy. The file introduces it as "a natural and grounded theme featuring earth tones inspired by dense forest environments."

Four colors make up the palette, each with a hex code and an assigned role. Forest Green, `#2d4a2b`, is the primary dark green. Sage, `#7d8471`, serves as a muted green accent, while Olive, `#a4ac86`, is the light accent color. Ivory, `#faf9f6`, covers backgrounds and text. The palette therefore has one primary color, two accents of different weight, and one color that handles both backgrounds and text.

Typography in Forest Canopy is split between two typefaces. Headers are set in FreeSerif Bold, and body text is set in FreeSans. The file records these assignments in two short lines:

```
- **Headers**: FreeSerif Bold
- **Body Text**: FreeSans
```

Taken together, the description, the four named colors and the two fonts are the visual definition that the Forest Canopy file provides.